# Phrasebook: from intention to identifier in the Anthropic PHP SDK

Each entry pairs something that a PHP developer wants to do with the exact name that the Anthropic PHP SDK uses for it.

**"Tell the Claude API which workspace I mean."** Send the workspace ID in the `anthropic-workspace-id` request header. This is required when the API key is a personal or service account key scoped to the organization. API keys are one authentication option; Workload Identity Federation is another.

**"Build a value object the recommended way."** Call the static `with` constructor and name its parameters:

```php
Base64ImageSource::with(data: 'U3RhaW5sZXNzIHJvY2tz', ...)
```

**"Build it with a builder instead."** The SDK offers this form too, although `with` is preferred:

```php
(new Base64ImageSource())->withData('U3RhaW5sZXNzIHJvY2tz')
```

**"Stop waiting sooner than 10 minutes."** Ten minutes is the default limit for non-streaming requests, and the `timeout` request option replaces it with a number of seconds. `RequestOptions::with(timeout: 20)`, passed as `requestOptions:` to `new Client(...)`, applies 20 seconds to all requests. `RequestOptions::with(timeout: 60)`, passed the same way to `$client->messages->create(...)`, applies 60 seconds to that call. The class to import is `Anthropic\RequestOptions`.

**"Catch API failures with one class."** Use `Anthropic\Core\Exceptions\APIException`. The SDK throws one of its subclasses in two situations: no connection to the API could be made, or the API replied with a 4xx or 5xx error.

**"Find out why the connection dropped or timed out."** Call `getPrevious()` on the `Anthropic\Core\Exceptions\APIConnectionException`. It hands back the underlying exception when there is one and `null` when there is not, so test the result before using it.